**Q: When Claude makes a document for me inside Claude.ai, is that the same Skills thing developers use? A coworker told me it was.**

Your coworker has it right, according to Anthropic's Claude Skills Cookbook. The cookbook, part of the anthropics/claude-cookbooks repository on GitHub, says that Skills power Claude's ability to create and edit documents directly in Claude.ai and in the desktop app. Skills are packages of instructions, executable code and resources that give Claude specialized capabilities. To see them in action in those products, the cookbook points readers to Anthropic's announcement "Claude Creates Files" at https://www.anthropic.com/news/create-files. The cookbook itself teaches developers how to use the Skills feature from Python notebooks.